**How to order the work on a macOS Zoom Meeting SDK integration**

The Zoom plugin for Claude, kept under `partner-built` in Anthropic's knowledge-work-plugins GitHub repository, helps plan, build, and debug Zoom integrations. Its advice for the Zoom Meeting SDK on macOS consists largely of instructions about what to do first. The steps below follow that advice.

1. **Begin at the macOS skill.** The plugin's file `skills/meeting-sdk/references/macos.md`, titled "Meeting SDK (macOS) Pointers", is a stable pointer for macOS Meeting SDK questions. It directs Claude to start at `../macos/SKILL.md`, so that document comes ahead of any design or debugging work.

2. **Prove the join path on the default UI.** An app built on the SDK can use either the default UI or a custom UI. The plugin's instruction is "Validate default UI join path before custom UI." A developer who plans a custom interface still confirms first that joining a meeting works through the default one.

3. **Check credentials and role ahead of host actions.** The plugin's wording is "Confirm auth/signature and role alignment before host actions." Two things are checked here: the auth or signature, and whether the role is aligned. Both checks come before the app attempts anything as host.

Steps 2 and 3 share a pattern, in that each places a verification ahead of a later piece of work. Custom UI waits on a validated default UI join path, and host actions wait on confirmed auth/signature and role alignment.